`required` and `null` work together in a Claude structured outputs schema to handle values that the input might lack. Keep the property in the `required` list and allow `null` for it. Without the `null` option, supported models such as `claude-opus-5-6` might make up a value when the input has none. Making the property optional brings a different problem: Claude might skip it even when the input does contain a value.